Every Monday, engineering manager Yuki scrambles to collect user numbers in the minutes before the weekly product sync. A calendar reminder tells her to run her usual request in Claude in Chrome, but she often dismisses it while dealing with something else.

Scheduling removes the need for the reminder. A workflow in Claude in Chrome, such as pulling metrics from Amplitude and Mixpanel dashboards into a summary, can be set to run at a chosen time. Yuki clicks the clock icon in the extension panel and sets the metrics pull to run on Monday morning. Claude then has the summary ready before the sync begins.

Claude reaches the dashboards through her existing browser sessions, so she needs to be logged into her analytics tools in Chrome for the pull.